**Worked Example: Taking FreshTrak to a New State**

*The problem.* Mid-Ohio Food Collective wanted to bring its pantry software, FreshTrak, to other food banks at scale, and this was the biggest idea its team had not managed to build. Two sources of variation stood in the way. Food banks are independent organizations, and regulations for federal food programs such as TEFAP and CSFP differ from state to state. Adapting the software for each deployment was manual work. Nick Davis, Chief Innovation Officer, quoted a saying from the field: "if you've seen one food bank, you've seen one food bank." He added that until AI, this made it extremely difficult to scale to the next state or location.

*The inputs.* The team gave Claude Code two things: the full FreshTrak codebase and the regulations of a new state.

*The output.* Claude Code produced an implementation that worked, was tested, and fit the way the platform had already been built. Engineers and local program staff review such rules against the state's guidance and sign off before release.

*The decision.* The engineers had tried several AI tools, and this result was the deciding moment. Over the six months before Anthropic's case study, most of the organization settled on Claude. "Other tools could write a function," Davis said. "Claude understood the whole system." He compared its reading of the code to that of a senior engineer who had been there for years.

*The wider results.* According to the case study, partner food banks now need 50% less onboarding and training time, and five more of the largest food banks in the country were being brought on. It also reports that new features go from idea to production in 24 to 36 hours rather than two to three months.